**`pause_turn` and the `continue` statement**

`pause_turn` is a `stop_reason` that the subagent loop in Anthropic's Python orchestration mode example for the Claude API answers by simply sending another request. The response content has already been appended as an assistant message, and `continue` jumps to the next iteration with no user message added. Since the loop is `for _ in range(MAX_SUBAGENT_TURNS)`, each pause consumes one of the allowed iterations.

```python
messages.append({"role": "assistant", "content": response.content})
if response.stop_reason == "pause_turn":
    continue
```